**The knowledge and docs connection in Claude Tag**

A knowledge and docs connection links a Slack channel using Claude Tag to a tool such as Google Drive, Notion or Confluence. With it, Claude answers marketing policy and process questions from the docs where those policies are written, replying in the thread where the question was asked. Typical requests in a marketing intake channel include whether the company can sponsor an event, who approves a use of the logo, and who owns customer stories. This works when the answer is actually written in the team's connected docs.